**Reference card: environment variables in a production worker container for self-hosted Claude Managed Agents**

In production, each session on a self-hosted Claude Managed Agents server gets its own container running `ant beta:worker run`. Some of the container's variables are supplied at launch, and others are baked into a custom image.

**Supplied at launch**

| Variable | Setting |
| --- | --- |
| `ANTHROPIC_BASE_URL` | A server address reachable from the container. The quickstart stack's `http://127.0.0.1:8400` does not qualify. |
| `ANTHROPIC_WORK_SECRET_FILE` | Path to a file holding the work item's secret, a credential valid for this session alone. Only the container's user may be able to read the file. |
| `ANTHROPIC_WORK_SECRET` | Not used here. The file replaces it. |
| `ANTHROPIC_ENVIRONMENT_KEY` | Never passed in, because it works for all sessions in the environment. |

To create the secret file, you can send the secret over the container's standard input and let the container write it out ahead of starting the worker.

**Baked into the image**

`histchars`, `HISTFILE`, and `INPUTRC` configure the shell behind the worker's `bash` tool so that commands run as the agent wrote them. An empty `histchars` stops `!` from being read as a history reference, the `INPUTRC` file turns off completion, and `HISTFILE=/dev/null` means no history file is read or written. `TERMINFO` names the directory containing `d/dumb`, the terminal description that the worker's `bash` reads.

These Dockerfile lines belong above any `USER` line. The version shown is for Alpine with `bash` installed:

```dockerfile
ENV histchars=
RUN printf '\nset disable-completion on\n' >> /etc/inputrc
ENV INPUTRC=/etc/inputrc TERMINFO=/etc/terminfo HISTFILE=/dev/null
RUN test -r /etc/terminfo/d/dumb
```

A different base, such as Debian or Ubuntu, keeps `d/dumb` under `/lib/terminfo` or `/usr/share/terminfo`. Use whichever one has it, both in `TERMINFO` and in the `RUN test` line, which halts the build when the file isn't there.